**Troubleshooting a hand-written Zoom RTMS client**

This guide draws on the manual WebSocket example in the RTMS skill of the partner-built Zoom plugin (anthropics/knowledge-work-plugins). An RTMS client keeps a signaling WebSocket for control and a media WebSocket for data.

*Is the opening sequence complete?* On signaling, the client's SIGNALING_HAND_SHAKE_REQ (`msg_type` 1) should be answered by SIGNALING_HAND_SHAKE_RESP (2), which supplies the media URL. Once the media handshake succeeds, the client sends CLIENT_READY_ACK (7). It goes over signaling, and it announces readiness to receive media.

*What does the handshake's `status_code` say?* The example treats 0 as success and lists these codes, which are not the complete set:

| Code | Name | Meaning |
|---|---|---|
| 0 | STATUS_OK | Success |
| 3 | STATUS_INVALID_SIGNATURE | Invalid signature |
| 8 | STATUS_DUPLICATE_SIGNAL_REQUEST | Duplicate signaling connection |
| 16 | STATUS_DUPLICATE_MEDIA_DATA_CONNECTION | Duplicate media connection |
| 40 | STATUS_INVALID_RTMS_SESSION_ID | Invalid RTMS session ID |
| 43 | STATUS_INVALID_MEDIA_TRANSCRIPT_SROUCE_LANGUAGE | Invalid transcript source language |

*Are heartbeats answered on both sockets?* The server pings with KEEP_ALIVE_REQ (12) and the client replies with KEEP_ALIVE_RESP (13). Signaling and media use the same two numbers, so each socket's handler needs the case.

*What happens after a drop?* Reconnection uses exponential backoff, meaning the wait doubles after each close. It begins at 1000 ms and is capped at 30000 ms. Close code 1000 marks an intentional close and ends the attempts.

```javascript
let retryDelay = 1000;

ws.on('close', (code, reason) => {
  if (code === 1000) return;
  setTimeout(() => {
    reconnect();
  }, retryDelay);
  retryDelay = Math.min(retryDelay * 2, 30000);
});
```

The error handler does nothing but log, since the connection will close next and that close triggers the reconnection.